Which Claude models can write a 250,000-token translation in one piece? A localization agency translating tabletop rulebooks needs the answer, since its job router may hand work to any of several models.

That length exceeds the 128K-token synchronous Messages API limit of Claude Opus 4.7 and the current lineup. On the Message Batches API, the beta header `output-300k-2026-03-24` raises the output limit to 300k tokens for nine models:

- **Opus:** Claude Opus 5.5, Claude Opus 5, Claude Opus 4.8, Claude Opus 4.7, Claude Opus 4.6
- **Sonnet:** Claude Sonnet 5.5, Claude Sonnet 5, Claude Sonnet 4.6
- **Haiku:** Claude Haiku 5.5

The router should send long rulebooks only to these models, as batch jobs carrying the header. Claude Opus 5.6, Claude Sonnet 5.6 and Claude Fable 5.2 do not appear on the list, so the agency should not count on 300k from them. The feature is in beta.